**Q: I'm new to this. What do I type to get Claude to start a prior authorization review with the skill from anthropics/healthcare?**

The `prior-auth-review-skill` in Anthropic's anthropics/healthcare repository is invoked directly with this line:

```
Use the prior-auth-review-skill
```

Its description also lists ordinary requests for which the skill should be used: "Review this PA request", "Process prior authorization for [procedure]", "Assess medical necessity" and "Generate PA decision". PA stands for prior authorization, and `[procedure]` is a placeholder for the procedure being requested. According to the same description, the skill also applies when processing clinical documentation for coverage policy validation and authorization decisions.